Before a Python project can call the Claude API through Anthropic's SDK, two things need to be in place. The interpreter must be version 3.10 or newer, which is the minimum that the library supports. The library itself must then be added to the environment. Running `pip install anthropic` does that and installs the Anthropic Python SDK.